**Q: A colleague told me the ElevenLabs and Claude voice notebook compares streaming methods and ends up favoring WebSockets. Is that accurate?**

Your colleague has it right. The Low Latency Voice Assistant Notebook in the ElevenLabs <> Claude cookbook, found in Anthropic's claude-cookbooks repository, covers the tradeoffs between different streaming approaches. It also explains why, in the cookbook's words, "WebSocket streaming provides the best balance of latency and quality" for the voice assistant. The cookbook's second piece, the script `stream_voice_assistant_websocket.py`, uses WebSocket-based streaming for minimal latency and is meant to be run after the notebook.